**Q: Since IT applied the HIPAA configuration, Claude Code won't fetch URLs. Does that mean it has lost the web entirely? And would a cloud session get around it?**

What you're seeing is the WebFetch tool being off. With the HIPAA configuration applied to a Claude Enterprise organization, whether the unified one or the earlier one, WebFetch is unavailable in Claude Code in the terminal. Web search still works there, so web access isn't entirely gone.

Moving to the cloud won't help. WebFetch is off in cloud sessions as well, even after an Owner turns cloud sessions on under the unified configuration. Turning WebFetch off also isn't a network block on your computer: shell commands and hooks that Claude Code starts keep your access.